Emem's listing in the Claude marketplace names three activities that the memory plugin for AI agents supports beyond private storage. A user can share sources with their organisation and with partners. A user can also watch places for change. The third activity is handing work between agents, so that work passes from one agent to another.